# Troubleshooting: Claude API requests to an older model return an error

**Symptom.** An integration that once worked now gets an error on every request, and its code has not changed.

**First check.** Compare the model ID in the request with the list below. A deprecation is the announcement that a model has a scheduled retirement date. After a retirement, requests to the model return an error.

| Model | ID | What happened | Recommended replacement |
|---|---|---|---|
| Claude Sonnet 3.7 | `claude-3-7-sonnet-20250219` | Retired February 19, 2026 | Claude Sonnet 4.6 |
| Claude Haiku 3.5 | `claude-3-5-haiku-20241022` | Retired on the Claude API February 19, 2026 | Claude Haiku 4.5 |
| Claude Haiku 3 | `claude-3-haiku-20240307` | Deprecated February 19, 2026; retired April 20, 2026 | Claude Haiku 4.5 |
| Claude Sonnet 4 | `claude-sonnet-4-20250514` | Deprecated April 14, 2026; Claude API retirement scheduled for June 15, 2026 | Claude Sonnet 4.6 |
| Claude Opus 4 | `claude-opus-4-20250514` | Deprecated April 14, 2026; Claude API retirement scheduled for June 15, 2026 | Claude Opus 4.8 |

**Fix.** Switch the request to the replacement in the last column. Both older Haiku models lead to Claude Haiku 4.5, and both older Sonnet models lead to Claude Sonnet 4.6.

**If the same model worked on another platform.** The two retirements of February 19, 2026 differed in scope. All requests to Claude Sonnet 3.7 began returning an error. For Claude Haiku 3.5, the error applied to the Claude API, while the model remained available on Amazon Bedrock and Google Cloud at that time.

**If your research depends on the old model.** Researchers who need Claude Sonnet 3.7 or Claude Haiku 3.5 can ask for ongoing access through the External Researcher Access Program.